"Sign out everywhere" (beta), used on a member of a Claude Team or Enterprise organization, ends that member's sessions on every device and revokes their trusted devices. Claude Code and Claude Desktop sessions authorized for the organization need to sign in again the next time they are used. Two things are left untouched: scheduled Claude Code routines keep running, and computers connected to Cowork are not unlinked.